**Is there a flag to fill in `email_address` on the messages endpoint?**

The local session messages endpoint of the Claude Compliance API (Claude Enterprise only) doesn't resolve emails, so `user.email_address` in its `session` envelope is always `null`. That value says nothing about whether the account still exists.

Take `user.id`, which is always set, and match it against the local session list endpoint, or retrieve the session itself:

```bash
curl --fail-with-body -sS \
  "https://api.anthropic.com/v1/compliance/apps/sessions/local/clls_01HxKpLmNoPqRsTuVwXyZaBc" \
  -H "x-api-key: $ANTHROPIC_COMPLIANCE_ACCESS_KEY" \
  -H "anthropic-version: 2026-10-21"
```

On those two endpoints a `null` email does carry meaning: the account was deleted, or the user is no longer a member of an organization that your key can read.